**Retrospective: the prototype script that became a web endpoint (Claude Managed Agents, PHP)**

Consider a team whose first Claude Managed Agents script did three things from top to bottom: it called `$client->beta->environments->create`, then `$client->beta->agents->create`, then `$client->beta->sessions->create`. To ship quickly, they pasted the whole script into an endpoint.

**What the script had right.** The agent came before the session. A session can only start from an agent that exists, so that ordering is required.

**What the move got wrong.** The team read "create the agent first" as "create the agent each time". Agents are persistent. The create call is setup work that happens once, and its returned ID is meant to be stored and reused by all later sessions. Making that call per request is an error.

**How the work was re-divided.** Managed Agents splits into a control plane, where agents and environments are created and updated, and a data plane, where sessions run using the saved agent ID. The team gave the first to the `ant` CLI and left only the second in the endpoint:

```php
$session = $client->beta->sessions->create(
    agent: $storedAgentId,
    environmentID: $storedEnvironmentId, // env_...
);
```

The environment value is the same kind of identifier the prototype had read from `$environment->id` after its create call: a string prefixed with `env_`.

**An option noted for later.** A bare ID is the simpler `agent` value. To state the version too, the PHP SDK has the typed form `BetaManagedAgentsAgentParams::with(id: $agent->id, version: $agent->version)`, which carries both.